An expense-tracking app uses Claude Platform behind the scenes to sort uploaded receipts into fixed categories. Customers see only a label such as "Travel" and never write instructions to the model. The developer is sketching a setup with a separate profile per customer for Anthropic's safeguards program, and isn't sure the app is covered at all.

Coverage under Enterprise Frontier Safeguards (EFS, in beta) turns on whether the product is a promptable offering, meaning that people outside the company prompt the model and get open-ended responses. The receipt sorter isn't one, so the company's EFS application covers it along with the company's internal use.

The setup is simpler than the sketch. For an externally used product that isn't a promptable offering, the developer sets up EFS with one user profile for the whole application.